**Claude Desktop starts with nothing to connect to after a profile change**

A device that launches Claude Desktop with no connection after a policy update may have received a profile that displaced the user's own configuration while supplying no inference provider, bootstrap keys, or other connection. One key with this effect is `allowedEgressHosts`. Add it only to a profile that also sets the connection. For a profile meant to keep the local configuration, leave the key out and have users enter hosts under **Capabilities > Allowed egress hosts** in the in-app configuration window.